**Q: Our development office runs on Raiser's Edge NXT. Is there a way to have Claude work with that data, and would it see everything in there?**

Yes. The Blackbaud connector gives Claude secure access to your Raiser's Edge NXT fundraising data. Once it is connected, you can use ordinary natural-language requests to look up donor profiles, go through gift history, search events, and draft personalized communications.

As for what it sees, Claude reaches only the data that your own Blackbaud account is authorized to access. Connecting Blackbaud to Claude doesn't open up records beyond those permissions, so what Claude can retrieve for you follows what your Blackbaud account allows.